**Scope of the refusal fallback middleware: beta Create a Message only**

The Claude SDKs' beta client-side refusal fallback middleware acts on one kind of call: Create a Message sent through the beta namespace, streamed or not. Anything else goes through unmodified. Its sole retry trigger is `stop_reason: "refusal"`, whichever refusal category applies. When the first request fails with an error, no fallback model is tried and the error returns to your code the usual way.